**Limiting host apps after opting in to merged parent settings**

After enabling `parentSettingsBehavior: "merge"`, an administrator may want apps that launch Claude Code to tighten policy without loosening it. The closest the filter on those host-supplied parent settings can get requires a separate lock for each of five areas, since none restricts another. Permission rules use `allowManagedPermissionRulesOnly`, MCP servers use `allowManagedMcpServersOnly`, hooks use `allowManagedHooksOnly`, network domains use `sandbox.network.allowManagedDomainsOnly`, and read paths use `sandbox.filesystem.allowManagedReadPathsOnly`. Deploy them with their allowlists wherever the merge opt-in is set. Collectively, these keys are the `allowManaged*Only` locks.